Olu contributes to the Model Context Protocol (MCP) and believes hardly anyone uses a certain optional capability. He would like to propose retiring it and goes looking for a project dashboard of usage counts to attach as proof.

SEP-2596, the feature lifecycle and deprecation policy created 2026-04-17, does allow a feature to be deprecated on the grounds of "negligible adoption." When it was written, though, the MCP project had no shared telemetry, and choosing a telemetry source was left as an open question. Until one exists, the criterion rests on SDK maintainer attestation, meaning SDK maintainers vouch for how little the feature is used. Olu's practical step is to seek that attestation from SDK maintainers to support his deprecation proposal.